**Where should I split the history when I compact older messages and keep newer ones? Does the role at the boundary matter in the Claude API?**

It matters if you want to keep thinking valid on a model with preserved thinking, like claude-opus-5-5. The first message you keep after the compaction block needs a different role from the last message that was summarized, and it can't be a mid-conversation `role: "system"` message. If either rule is broken, the API merges that first kept message into the last summarized one.

One reliable way to choose the split is to compact exactly the `messages` of a request you have already sent. The kept turns then begin with Claude's reply to that request, which gives you a correct first kept message. Compaction is in beta under the `compact-2026-09-04` header.